**Access that follows the org chart**

Amara administers Claude at a biotech company where needs split neatly by department. Engineers write code, scientists research, and the commercial staff mainly draft and look things up. She has been tracking who should get what in a spreadsheet with one tab per department.

Claude Enterprise role-based permissions support a department-based pattern, in which each custom role maps to a department. A typical layout looks like this:

- "Engineering": chat, Cowork, Claude Code and code execution
- "Research": chat, web search, memory and projects
- "Business": only chat, web search and projects

Amara creates the roles and assigns each department's group to its corresponding role. The features must also be on at the organization level. Her groups can be built manually in Claude or synced from her identity provider via SCIM.